`view="basic"` is the default for `client.beta.memory_stores.memories.list` in the Python SDK, and it returns metadata only. Listing a Claude Managed Agents memory store (public beta) without further options therefore leaves out the text of each memory, the files that the store holds. Passing `view="full"` adds `content` to the items:

```python
for m in client.beta.memory_stores.memories.list(store.id, path_prefix="/", view="full"):
    if m.type == "memory":
        print(m.path, m.content)
```

The `type` check skips `"memory_prefix"` entries, which are directory-like nodes that carry just a `path`.